**Worked example: what reaches the browser when a Claude stream is relayed**

A team builds a chat page on the Claude TypeScript SDK. The server opens a stream with `client.messages.stream` and passes it straight through:

```typescript
return new Response(stream.toReadableStream());
```

The page holds no API key. It imports `MessageStream` from `@anthropic-ai/sdk/lib/MessageStream` and reconstructs the stream from the server's response `res`, gaining `.on("text")` and `finalMessage()`:

```typescript
const stream = MessageStream.fromReadableStream(res.body!);
```

Consider a reply made of one text block. The Messages API uses six event types, and all of them cross the wire in this order:

1. `message_start` comes a single time, first, with the message metadata.
2. `content_block_start` marks the opening of the text block.
3. `content_block_delta` repeats for every token or chunk of text.
4. `content_block_stop` marks the end of the block.
5. `message_delta` brings `stop_reason` and usage.
6. `message_stop` comes a single time, last, to say the message is complete.

Now suppose the reply also includes a `tool_use` block, which is Claude's request to call a tool. That block produces its own start, delta and stop events, and the relay forwards them just like the text events. Thinking is forwarded as well. Rendering only `.on("text")` changes what the page draws, but the other events have still been delivered to the browser.

The team wants users to receive the answer alone, so it stops relaying the full stream and has the server send only the text.